The claude-tag-plugins Code of Conduct (`CODE_OF_CONDUCT.md` in anthropics/claude-tag-plugins on GitHub) applies in two settings. It covers all community spaces, and it also covers an individual who is officially representing the community in public spaces. The document gives three examples of such representation: using an official e-mail address, posting via an official social media account, and acting as an appointed representative at an online or offline event.